To choose the period covered by the Claude API's legacy Messages usage report, a caller supplies one mandatory and one optional RFC 3339 timestamp to `GET /v1/organizations/usage_report/messages`. Usage comes back in time buckets aligned in UTC to the start of a minute, hour or day. The lower bound, which selects buckets starting on or after it, must always be sent and is named `starting_at`. The upper bound, which selects buckets ending before it, may be omitted and is named `ending_at`.

```bash
curl -G https://api.anthropic.com/v1/organizations/usage_report/messages \
    -H 'anthropic-version: 2026-10-21' \
    -H "Authorization: Bearer $ANTHROPIC_API_KEY" \
    -d 'starting_at=2024-10-30T23:58:27.427722Z'
```